**Progress update versus first running result when results collide**

A progress update and a first running result are both running results for an async tool call on the Claude API, but they are treated differently when a newer result for the same call must go in their `user` message, as after a left-out response. A progress update is replaced by one block holding both outputs and the new result's `status`. Phrases like "so far" may remain, because the API tells Claude a late result's `status`. A first running result gives way to a final result alone, which keeps the job ID or other identifier.